**Q: Subagents in Claude Managed Agents: session parameter or agent parameter?**

Agent parameter. Set `multiagent` on the agent, the persisted config that sessions reference:

```
multiagent: {
  type: "multiagent_20261001",
  subagents: {...},
  workflows: {type: "enabled"}
}
```

The `{...}` stands for your subagent configuration. Don't stop at the config block: add a line to the agent's system prompt for workflow runs, saying when to start one. A workflow run is a background run in which the agent runs many agents in phases.

Once a multiagent session is going, your client deals with two more concepts, session threads and cross-posted tool confirmations. Multiagent coordination is part of the Managed Agents beta, covered by the `managed-agents-2026-04-01` header.